**I'm starting a brand-new service that will manage MCP tunnels. Which API should I build on, and what header and permissions does it need?**

Build on `/v1/tunnels` on the Claude API. Requests there carry this beta header:

```
anthropic-beta: mcp-tunnels-2026-06-22
```

For authorization, use a WIF token that has the `workspace:manage_tunnels` scope.

Skip the older Admin API route `/v1/organizations/tunnels/{tunnel_id}/archive`. It is deprecated, superseded by `/v1/tunnels`, and due for removal after a migration window. Its header (`mcp-tunnels-2026-05-19`) and scope (`org:manage_tunnels`) remain usable for existing integrations during that window, so you may still see them in older code, but a new service should start with the newer pair.